Timing outreach depends on knowing when something happened, such as when a company closed a funding round or when a contact changed jobs. Hiring surges, headcount changes and leadership moves are other events of this kind. Lusha calls them buying signals, and its plugin in the Claude marketplace attaches a date to each one so that users can choose when to make contact.